freee-mcp is software that freee released as official OSS, meaning open-source software. Its design philosophy was one topic of a Code with Claude session given by Ryu Yokoji, who is Co-Founder and CAIO of freee. Yokoji walked through that philosophy in the context of freee rebuilding its product to become the SaaS, or software as a service, that AI finds easiest to use.